**The local configuration file is user-editable**

The local configuration file in Claude Desktop on 3P, the desktop app on a third-party cloud provider, can be edited by users, so it is the wrong place for settings an organization wants fixed. Those settings should come from the Enterprise Admin Console, an MDM profile, or a bootstrap server, and each should be set before the first user signs in. The console by itself does not keep a device on those settings; that also takes `forceLoginOrgUUID` in a machine-level managed profile. Afterward, admins check on a test device which settings users can still change.